# Questions and answers: approving commands outside the sandbox in the Python Agent SDK

**What does a handler for unsandboxed Bash requests look like?**

In the Claude Agent SDK for Python, it is an async permission callback that receives the tool name, the tool input and a `ToolPermissionContext`, and returns an allow or a deny result. It singles out Bash calls in which the model set `dangerouslyDisableSandbox`. Those commands have full system access, so approval should depend on your own logic, represented here by `is_command_authorized`.

```python
async def can_use_tool(
    tool: str, input: dict, context: ToolPermissionContext
) -> PermissionResultAllow | PermissionResultDeny:
    if tool == "Bash" and input.get("dangerouslyDisableSandbox"):
        if is_command_authorized(input.get("command")):
            return PermissionResultAllow()
        return PermissionResultDeny(message="Not authorized outside the sandbox")
    return PermissionResultAllow()
```

**How is it connected to `query()`?**

Pass a streaming prompt (an async generator) together with these options:

```python
options = ClaudeAgentOptions(
    sandbox={"enabled": True, "allowUnsandboxedCommands": True},
    permission_mode="default",
    can_use_tool=can_use_tool,
)
```

**Does it see every such request?**

No. It handles only the requests that reach it. Those already approved by an allow rule, such as `Bash(curl *)`, skip the handler.

**Is `excludedCommands` the same mechanism?**

The two are separate. An `excludedCommands` entry removes a call from the sandbox with no model involvement. Under `allowUnsandboxedCommands`, the model has to request the exception with `dangerouslyDisableSandbox`, and the request passes through permission evaluation.

**Do older SDK versions need anything extra?**

Versions before 0.2.140 do. Code that uses `can_use_tool` with `query()` on those versions must also register a `PreToolUse` hook returning `{"continue_": True}`, so that the input stream stays open for the handler.